An in-house lawyer at a furniture maker has three papers on her desk: a supplier contract, a confidentiality agreement and a software subscription. The head of purchasing wants her findings in business language.

One command in the commercial-legal plugin of Anthropic's Claude for Legal handles all three documents:

```
/commercial-legal:review
```

It reviews a vendor agreement, an NDA or a SaaS subscription, and three skills sit behind it: vendor-agreement-review, nda-review and saas-msa-review.

The version for the purchasing head comes from a different skill, stakeholder-summary, which translates a review into a summary for business stakeholders. That skill has no slash command of its own, so there is no command name for her to type. Both the review and the summary are drafts for attorney review, not legal conclusions.